During a noisy load test, an operations administrator named Hana wants to stop trace data from reaching her monitoring tool for a weekend. Her plan is to remove the feed on Friday and undo the removal on Monday.

That undo does not exist in the Claude API. The feed is a telemetry destination, a place the API sends spans to, and removing it with `DELETE /v1/organizations/telemetry_destinations/{destination_id}` is permanent. A deleted destination can't be read, can't be listed, and can't be restored. The call removes the destination's workspace list as well, so Hana could not look up afterwards which workspaces it had covered. The Delete a Telemetry Destination endpoint fits when she is finished with a destination for good. If she may need its details later, she should note them down before sending the request.